Token tracking on `/v1/organizations/usage_report/messages` covers uncached input, cached input, cache creation and output tokens. Beyond tokens, the endpoint records usage of server-side tools such as web search. It is the usage endpoint of the Usage and Cost API on Claude Platform, a legacy API that Claude Console organizations call with Admin API credentials. Anyone planning a new integration should use the Usage and Cost Analytics API, currently in beta.